For getting something an AI has built onto the web, the Claude marketplace lists a plugin with the tagline "Publish the apps your AI builds." The listing says that web pages, sites, APIs, bots and scheduled jobs are given their own URL and placed on a server that keeps them running. The plugin that makes this offer is called Server4Agent.